`issuer_url` and `name` are the two required arguments of `anthropic_federation_issuer`, the Anthropic Terraform provider resource that registers an external OIDC identity provider. The value of `issuer_url` is compared with the JWT `iss` claim and must match it exactly. The `name` is a slug identifier made of lowercase letters, digits and hyphens. It has to be unique within the organization, and reusing a name that already exists returns 409.

```terraform
resource "anthropic_federation_issuer" "example_federation_issuer" {
  issuer_url = "https://token.actions.githubusercontent.com"
  name       = "github-actions"
}
```